**Q: My students are juggling classes and cases. I'm guessing /client-comms-log means they have to write up and format a long report after every call?**

No, the skill is designed to be light. In Anthropic's legal-clinic plugin (anthropics/claude-for-legal), /client-comms-log describes the student's job as writing a two-sentence entry after every client contact. Formatting that entry and appending it to the case's log is the skill's part of the work. It is also light in what it loads. The skill is case-scoped, meaning it works on one case's log, so it does not heavily read the plugin's configuration file at `~/.claude/plugins/config/claude-for-legal/legal-clinic/CLAUDE.md`. Its append target is the case's own `log.md` file.